# Code review: a redundant `--beta` flag in an `ant` script

A pull request added this line to a shell script that lists agents with `ant`, the Claude API's command-line interface:

```bash
ant beta:agents list --beta managed-agents-2026-04-01
```

**Reviewer:** The `--beta` flag can go. Agents are in beta, and commands under the `beta:` prefix send the right `anthropic-beta` header for their resource automatically. The flag is meant for overriding the default, for example to opt into a different schema version.

**Author:** How do I verify that the header goes out without it?

**Reviewer:** Run the command without `--beta`, and put the global `--debug` flag in front of the resource and action:

```bash
ant --debug beta:agents list
```

The request headers in the trace include these lines:

```text
Anthropic-Beta: managed-agents-2026-04-01
Anthropic-Version: 2026-10-21
Authorization: Bearer <REDACTED>
```

The first is the value that your script passes by hand, supplied here by the CLI. The second is the version header, `2026-10-21` in this trace. The third shows that authentication uses a Bearer credential in `Authorization`.

**Author:** Does that trace print my API key?

**Reviewer:** No. The CLI redacts API keys in `--debug` output, which is why the line ends in `<REDACTED>`. If you want to check which other flags and parameters this subcommand takes, run `ant beta:agents list --help`.

The merged line was:

```bash
ant beta:agents list
```